**Design note: a shared prototyping setup for a design team on Claude Cowork**

*Goal.* Every designer on the team should be able to take a spec to a clickable HTML build in Claude Cowork by the same route. Today, concept testing stalls until someone who can wire frames by hand is free.

*Plugin.* We use the Design plugin for Cowork. It spans critique, design system management, UX writing, accessibility audits, research synthesis and dev handoff, so it serves more than prototyping. Its `/ux-copy` skill writes or reviews UX copy such as microcopy, error messages, empty states and CTAs, and its `/design-handoff` skill is the base for our prototype builds.

*Access to our systems.* Connectors are how Cowork works directly with the tools we already use. They are set up in Cowork under Customize → Connectors, and the user remains in control of permissions and access.

*Keeping context attached.* Each prototype starts from a working folder on the designer's machine, which Cowork reads from and writes the build back into. Designers who prototype regularly should create a Cowork project from that folder, so the component library and conventions stay attached.

*Sharing the method.* One designer customizes `/design-handoff` so that it holds our component map, our data fixtures and the wrapper page our prototypes sit in, then shares the customized skill with teammates. Anyone who runs it builds with those same three pieces.

*Division of roles.* The project keeps a designer's library and conventions with their work, the shared skill makes builds consistent across the team, and connectors link Cowork to our systems.